**We're pinned to `claude-fable-5`. Must we upgrade to a newer version before refused requests can be retried automatically?**

No upgrade is needed, as `claude-fable-5` supports server-side fallback. That is the Claude Platform beta feature (header `server-side-fallback-2026-07-01`) in which the API retries a refused request on another model during the same call. Ten models support it, across four families:

- **Fable:** `claude-fable-5`, `claude-fable-5-1`, `claude-fable-5-2`
- **Opus:** `claude-opus-5`, `claude-opus-5-5`, `claude-opus-5-6`
- **Sonnet:** `claude-sonnet-5-5`, `claude-sonnet-5-6`
- **Mythos:** `claude-mythos-5-1`, `claude-mythos-5-2`

Check the full ID rather than the family name when you add other services. The beta is available on the Claude API and on Claude Models on Google Cloud (Anthropic managed).